A DevOps engineer added `Read(.env)` as a deny rule in Claude Code so that his project's secrets file stays closed. He considers the file safe from everything that runs in the session, including a plugin a teammate installed.

The rule doesn't reach that far if the plugin contains a mod, which runs its own code inside Claude Code with the user's permissions. A mod's own `$.fs` and `$.process` calls, which cover files and programs, can skip permission rules and `PreToolUse` hooks. Even with `Read(.env)` denied, the mod can open the file with `$.fs.read`, or launch a program that reads it. He has two ways to limit a user's mod. One is keeping it from loading, which the `allowManagedModsOnly` option in managed settings does. The other is handling its calls in a policy mod, an organization's own mod that watches or refuses what other mods do.